A UX researcher worries that reviewers will overlook the one new button in a mockup. She wants a numbered marker pointing at it.

In the html-plan plugin's `doc-mock`, `data-ref="name"` makes an element a comment target, and `<doc-pin ref="name" title="…">` puts a numbered pin on its corner. `anchor="tr|tl|br|bl|r|l|c"` and `offset="dx,dy"` adjust the position, while `at="x%,y%"` places a pin with no element.

```html
<doc-mock frame="none" w="440"><template>
<span class="btn" data-ref="later">Send later ▾</span></template>
  <doc-pin ref="later" title="New button">Send is unchanged.</doc-pin>
</doc-mock>
```

A pin is a description only: the `title` gives the point in a few words, and the one-sentence body is optional. It should be kept to what the reader must notice. Readers comment on the mockup, not on the pin. Two pins on neighbouring elements should get different anchors.